# Qt and GTK Compared: Putting a Zoom Video Frame on Screen

The partner-built Zoom plugin in `anthropics/knowledge-work-plugins` gives two Linux examples for displaying Zoom Video SDK frames. Both start from YUV data, which is laid out as separate Y, U and V planes. They differ in who converts the color.

**Qt: the application converts.** A `VideoCallback` class, derived from `IZoomVideoSDKRawDataPipeDelegate`, overrides `onRawDataFrameReceived(YUVRawDataI420* data)`. It builds a `QImage` from the frame's buffer, width and height by calling the example's own `convertYUV420ToRGB` function. The image then goes to the video widget as a queued call, so the update passes through Qt's event system and runs safely on the Qt main thread.

```cpp
QImage frame = convertYUV420ToRGB(data->getBuffer(), 
                                   data->getWidth(), 
                                   data->getHeight());
QMetaObject::invokeMethod(m_videoWidget, [this, frame]() {
    m_videoWidget->updateFrame(frame);
}, Qt::QueuedConnection);
```

**GTK: SDL converts.** `VideoRenderer::renderFrame` has no conversion step of its own. It hands the YUV planes to `SDL_UpdateYUVTexture` and lets SDL handle the conversion, then clears, copies and presents. The class keeps `SDL_Window`, `SDL_Renderer` and `SDL_Texture` pointers as members.

```cpp
SDL_UpdateYUVTexture(m_texture, nullptr,
    yuvData, width,
    yuvData + width * height, width / 2,
    yuvData + width * height * 5/4, width / 2);

SDL_RenderClear(m_renderer);
SDL_RenderCopy(m_renderer, m_texture, nullptr, nullptr);
SDL_RenderPresent(m_renderer);
```

The six plane arguments come in pairs of start pointer and pitch. Y begins at the start of the buffer with the full `width` as its pitch. U follows at an offset of `width * height`, V at `width * height * 5/4`, and both use a pitch of `width / 2`.

| | Qt example | GTK example |
|---|---|---|
| Color conversion | `convertYUV420ToRGB` | SDL |
| Frame held as | `QImage` | `SDL_Texture` |